Samuel, a developer who recently joined a Model Context Protocol (MCP) working group, keeps asking in chat which decisions the group takes at which level. He has started a private notes file of the answers.

The answer is already written in the group's charter. Each MCP working group's charter has an Authority and Decision Rights table that records the decisions the group takes at each level. That table is approved together with the charter.

Should Samuel think an entry is wrong, the table changes through the process for amending a charter: a Lead, a Facilitator or a Core Maintainer proposes the change, Core Maintainers approve it, and it is recorded in the charter's Changelog. Since Samuel holds none of those roles, he would raise his concern with someone who does.